A mushroom-foraging guide answers questions about look-alike species, and its developer has written a loop that catches a refusal from Claude, swaps the model name and tries again. The Claude SDKs already do this job through client-side fallback, a beta feature for the Messages API.

The developer gives the SDK client an ordered list of backup models. After a refusal, the SDK sends the same original request to the next model on the list. It continues until a model answers or the list runs out.

One detail affects the cleanup of the old loop. If every model declines, nothing is thrown: the app receives the last refusal as a response. The foraging guide therefore still needs a branch that recognizes a refusal and shows the user a suitable message.